**Questions and answers: exposure figures and the attorney brief in `/matter-close`**

*Why does the matter-close skill collect numbers at the end of a matter?*
The skill, part of the litigation-legal plugin in Anthropic's claude-for-legal repository, holds that the outcome is the single most valuable data point a litigation portfolio generates. Outcomes calibrate the risk framework used on future matters, so the skill captures them structurally to make the record useful and not merely archived.

*What counts as final exposure?*
It is the actual cost to the company, made up of the settlement amount, fees, and injunctive or structural cost. The skill compares this with the exposure range estimated at intake.

*What is reserve accuracy?*
It is the booked amount compared with the actual amount. The skill records it only if the matter was reserved.

*What happens when a non-lawyer has not taken the closure to an attorney?*
The skill tells Claude to generate a one-page brief that the user can bring to one. The same figures appear in it: final exposure versus initial, and reserve accuracy. The brief also describes the matter, the resolution type and its terms, any related matters or appeals that are still live, what could go wrong if the matter is closed prematurely, and the questions to put to the attorney.

*Where does the skill send someone who needs to find a lawyer?*
It calls the referral service of the user's professional regulator the fastest starting point. Its examples are the state bar in the US, the SRA/Bar Standards Board in England & Wales, and the Law Society in Scotland, Northern Ireland, Ireland, Canada or Australia, or the equivalent body in another jurisdiction.